Lena, a freelance developer, has a script that picks up her most recent Claude Code conversation without opening an interactive session. One afternoon it stops instead of answering and prints a message that begins with `This session was started with`. She wants the conversation to carry on under the account she is signed in to now.

The `--allow-account-switch` flag is meant for this case. When `claude -p` (the non-interactive mode that answers a query and exits) is used with `--resume` or `--continue` and halts with that message, adding the flag continues the session on the current sign-in:

```bash
claude -p --continue --allow-account-switch "query"
```

The flag requires Claude Code v2.1.341 or later. If her installation is older, `claude update` moves it to the latest version.